A workflow that writes a Word report and exports it to PDF, or that joins custom domain logic with document generation, can draw on several Agent Skills in one Claude Messages API call. Skills listed together in the `container` parameter combine their work, which is known as composition. There is a ceiling on how many you can list: 20 is the maximum number of Skills for each request. All of them, whether pre-built or custom, require code execution.